Museum visitors at an audio-guide kiosk often walk off while Claude is still describing a painting, and the next person taps a different artwork. The kiosk software, written in Rust, needs to abandon the old description immediately. Its developer has been looking for some stop or abort method to call.

In the Anthropic Rust SDK (currently in beta), the way to cancel is to drop the stream. Letting the variable go out of scope does this, and so does Rust's standard `drop`:

```rust
let mut stream = client.messages().create_stream(params).accumulate().await?;
while let Some(event) = stream.try_next().await? {
    if visitor_left() {
        break;
    }
    if let Some(text) = event.text_delta() {
        print!("{text}");
    }
}
drop(stream);
```

Here `visitor_left()` is the kiosk's own check. The rule extends past streams: any Claude API request made through the SDK that hasn't finished is cancelled when it is dropped.